A project-planning agent used to keep a visible checklist while it worked. After Olu switched it from Sonnet 4.6 to Opus 5.5, the checklist panel in his app stayed empty.

The explanation lies in the TypeScript Claude Agent SDK. Version 0.3.268 changed the task-tracking tools to be default tools only on Claude 3.x, Opus 4.0–4.7, Sonnet 4.0–4.6 and Haiku 4.5. The tools concerned are TaskCreate, TaskGet, TaskUpdate, TaskList and TodoWrite. Sonnet 4.6 falls within that set of models and Opus 5.5 does not, so the tools stopped being included by default when he changed models.

On any model outside the set, the tools have to be named explicitly. Olu lists the ones his panel depends on in `tools` or `allowedTools`.